**Two exceptions to "compares what you sent"**

The prefix check on Claude models with preserved thinking, such as Claude Mythos 5.1, ordinarily compares the `system`, `tools`, and messages that you sent ahead of a thinking block. A file sent by URL is one exception: the API compares what it fetched instead. An MCP tool list is the other, on the Claude API, where the fetched list is what gets compared. In both cases, content retrieved on a later request has to match what was recorded when the thinking was produced.